**Q: Our dashboard shows a new spend limit with `limit_usd` of 50000. The field name says USD, so did somebody really set a $50,000 limit?**

No, that limit is $500. On the Claude Compliance API activity `platform_spend_limit_created`, `limit_usd` is the spend limit threshold in USD cents, so divide by 100 before displaying dollars.

The activity comes from `GET /v1/compliance/activities` and records that an org-level fixed-dollar spend limit was created. Its `limit_action` field gives the action taken when the limit is reached, either `notify_only` or `notify_and_pause`. The relevant fields of such a record could look like this:

```json
{
  "type": "platform_spend_limit_created",
  "limit_action": "notify_only",
  "limit_usd": 50000
}
```

Both `limit_usd` and `limit_action` are optional and can be `null`, so have the dashboard check for a value before converting.